**Distances of 0.71 and 0.72**

A cosine distance of 0.71 put a sample report's software engineering section at the top of a vector search, ahead of the methodology section, which came second with 0.72. The smaller number won because lower distances signal higher similarity. Both scores belong to the Retrieval-Augmented Generation (RAG) example in Claude Academy's "Claude with Amazon Bedrock" course, where the question asked was "What did the software engineering dept do last year?"